A university systems administrator manages Linux workstations where home directories are mounted on demand by autofs. He wants Claude Code to start well on these machines, including some where the mount point lies deeper in the tree.

Claude Code 2.1.323 improved start-up on Linux when `/home` is an autofs map: Claude Code no longer looks up files in `/home` itself. For a map root deeper than one folder below `/`, the instruction is to set `CLAUDE_CODE_AUTOMOUNT_ROOTS`. On workstations where the map is `/home`, upgrading to 2.1.323 brings the improvement. On those where the map root sits two or more folders below `/`, the administrator sets `CLAUDE_CODE_AUTOMOUNT_ROOTS` for that root.